**Three things that bring a Claude tool loop to a close**

Most runs of Anthropic's SDK tool runner (beta), the helper that executes tools and feeds results back to Claude, end on their own: Claude answers without requesting a tool, and the loop is over. A developer can add two more endings. A numeric ceiling stops the runner after a set number of iterations; that option is `max_iterations`, and it has no effect unless configured. A decision made in the loop body, at whichever iteration the code chooses, is expressed with an ordinary `break` statement.